**Q: I assumed the Adobe CJA plugin for Claude was only for asking one-off questions in chat. Is that right, or can developers build on it?**

That assumption is too narrow. According to its Claude marketplace listing, the Adobe Customer Journey Analytics (CJA) plugin supports querying metrics, dimensions and segments programmatically. The listing says this is meant for integrating cross-channel journey data from Adobe Customer Journey Analytics into AI agents, workflows and applications. It also says users can build analysis pipelines that match their own methodology. Conversational answers are part of the offering too, but the listing describes programmatic use alongside them.